Halfway through a chat, a conference-scheduling agent learns that a keynote has moved rooms. Its code overwrites the old agenda near the start of the prompt, resends the history, and gets a 400 error back.

This can happen in the Messages API on Claude models with preserved thinking. On those models, a request that edits earlier content can get a 400 error when it sends thinking blocks back. The warning matters for prompt caching layouts that keep documents in their own `cache_control` segment so that they can be updated.

During a conversation on such a model, the change goes in a new message and the earlier content stays as it was. The agent appends an entry like this to `messages`:

```json
{ "role": "user", "content": "Agenda update: the keynote is now in Hall B." }
```

Appending a turn without changing earlier content also lets the previously cached segments be reused.